# Comparison: Carvana's Homegrown Slack Bots and Claude Tag

The online car retailer Carvana built Slack-based AI twice, first as an agent loop (one API call connected to a few tools, occasionally taking a second pass) and then, roughly a year before Anthropic's case study, as the Claude Agent SDK inside a Slack app. The aim in both cases was AI that whole teams could observe and join. Carvana then replaced both with Claude Tag. The table follows the case study and the statements of Alex Devkar, Carvana's SVP of Engineering and Analytics.

| Question | Homegrown bots | Claude Tag |
|---|---|---|
| Who runs it? | A small Carvana team, on top of its real work | Anthropic handles hosting, authentication, and the underlying infrastructure |
| How are team permissions kept? | Connecting more services while preserving team-specific permissions would have required significant additional work | It can run under its own scoped identities |

Devkar's objection to the internal tools was cost of upkeep: they showed what was possible, but the time and resources belonged elsewhere in the business.

The feature that sold him on the replacement was the bundle, a packaged set of instructions, tools, and access scoped to one team's use case, which can be dropped into a single Slack channel. "Bundles are one of Claude Tag's most valuable capabilities," he said.

Access handling was what let Carvana deploy Claude Tag everywhere. The company set up one connection to its cloud data warehouse, plus separate identities that give individual teams their own slice of the data. Of those controls, Devkar said, "Previously, we would have had to build and maintain those protections ourselves."